**Q: I'm new to Zoom's Video SDK and building an Android app. Where do I get the key, and can I skip it?**

You can't skip it. The partner-built Zoom plugin in Anthropic's knowledge-work-plugins repository has a video-sdk skill, and that skill's Android environment variables reference marks `ZOOM_VIDEO_SDK_KEY` as required. The variable holds one part of the Video SDK credential pair.

To find the value, go to Zoom Marketplace, open your Video SDK app, and look under App Credentials. The reference writes the path as "Zoom Marketplace -> Video SDK app -> App Credentials". The same location is listed for `ZOOM_VIDEO_SDK_SECRET`, which is also required but is marked server only.